**Q: We want to offer our research agent to another agent platform over MCP. I figured the Managed Agents TypeScript MCP server quickstart is the right thing to copy. Is it?**

It isn't built for that job. The `managed-agents/mcp-server-typescript` quickstart in anthropics/claude-quickstarts follows what its README calls the remote-control shape: it drives every agent that the server's credentials can reach through the raw session primitives, and it is meant for operating your own workspace from a chat window. The README describes another common shape, which publishes one agent as a purpose-built tool, such as `ask_research_specialist`, with per-caller keys and a continuation token for turns that outlast the client's timeout. It says to build that shape when handing a single agent to other agent platforms.